**Without `block_binding`, am I flying blind on history edits when Claude Sonnet 5.5 uses `"between_tools"` thinking?**

No, there is still a signal. It's true that `"between_tools"` (Claude Sonnet 5.5's replacement for the thinking type `"disabled"`) rejects `block_binding` with a 400. Send the preserved-thinking beta header alone instead. On a request that gets no error, the API then lists every thinking block that failed the prefix check as `thinking_mismatch_allowed`.

The prefix check verifies that the conversation before a replayed thinking block is unchanged, so such an entry tells you that your code edited something ahead of that block. Since `drop_block` doesn't exist in this mode, the fix is on your side: make the history append-only, or strip the thinking blocks from the edited turn on.